**Q: Can I stream the continuation when I resume a batch job?**

Some of my long Claude reports paused in a Message Batch, and I have their resumption tokens. I'd love to watch the remainder arrive live. And will one follow-up be enough?

**A:** Streaming isn't possible there, since Message Batches don't support it. With Resumable Messages (beta, header `resumption-2026-10-08`), create a new batch once the results are in hand, without delay, and include each token in a non-streaming request:

```json
"resumption": { "type": "enabled", "token": "Er0BCkYIBxgC..." }
```

That request ends with one `assistant` message containing the turn's `content` blocks so far, or no added message if none is complete. One follow-up may not be enough. When the new batch ends, check its `succeeded` results for another `available` token, send it back, and keep cycling until the turn ends.